A consultant opens her client project one morning and finds that she can scroll through the project chat but can't send anything. Her projects and tasks are all still there.

In Claude Desktop on 3P, this is what happens after an administrator turns off the managed-configuration key `projectCoordinatorEnabled`, which lets Claude coordinate projects across threads, files, and repositories. People keep their projects and tasks, and they can read project chats but not send messages there.

She should be careful with **Free up space**, which then deletes a thread's files together with the thread. Scheduled tasks are unaffected and keep running, even in paused projects. An administrator who wants those stopped as well has to turn off `scheduledTasksEnabled`.